**A scan too big for Claude to look at**

Elena works at a museum and uses Claude Code to help catalog digitized maps. She points Claude at one enormous high-resolution scan, and it comes back with an error instead of a description:

```text
File is too large to read as an image (the limit is 128MB): <path>. If it is an image, resize it or export a smaller copy, then read that.
```

Claude Code's Read tool loads at most 128 MB from an image file. A larger file isn't read at all, and Claude gets this error as the tool result.

What Elena does next depends on Claude's reaction. If Claude went on to resize the image or read a smaller copy, she does nothing. If Claude stopped at the error, she exports a copy under 128 MB herself, for example at a lower resolution, and points Claude at that file.